An engineer on a support team is writing the parser for a bot that reacts to incoming mail. She needs to know what one delivered occurrence looks like on the wire, and her bot must work both remotely and as a local process.

With push delivery in the MCP Events extension (SEP-3415, created 2026-10-05), each event on an `events/stream` subscription is a `notifications/events/event` notification. Its params hold `eventId`, `name`, `timestamp`, `data`, `cursor` and a `_meta` object with the subscription ID:

```json
{"jsonrpc":"2.0","method":"notifications/events/event","params":{"eventId":"evt_001","name":"email.received","timestamp":"2026-02-19T15:30:00Z","data":{"messageId":"msg_xyz","from":"dsp@anthropic.com","subject":"MCP spec review"},"cursor":"historyId_99842","_meta":{"io.modelcontextprotocol/subscriptionId":1}}}
```

The framing depends on the transport. Streamable HTTP carries notifications as SSE `data:` frames, while stdio writes them as newline-delimited JSON messages on stdout. She needs two small readers and one handler for the notification itself.